Priya's platform team runs several agents for a logistics company, and she keeps a shared spreadsheet where colleagues are supposed to log every change to an agent deployment. Half the rows are missing. The Claude API's compliance activity feed, read with `GET /v1/compliance/activities`, already records these events for agent deployments on the API platform under seven activity types:

- `platform_agent_deployment_created`
- `platform_agent_deployment_updated`
- `platform_agent_deployment_archived`
- `platform_agent_deployment_deleted`
- `platform_agent_deployment_paused`
- `platform_agent_deployment_unpaused`
- `platform_agent_deployment_run_triggered`

She passes the types she wants in the `activity_types[]` query parameter, which cannot be combined with `exclude_activity_types[]`. The list is paginated, and a page can hold fewer than `limit` activities while `has_more` is `true`, so her script keeps paging until `has_more` is `false`.